**Q: My script waits for a Claude message batch to report "completed" and I'm starting to doubt that string. What status should I be looking for?**

Look for `ended`. In the Claude Cookbook's batch processing example (October 8, 2024), which uses the Message Batches API through the Python SDK's beta `client.beta.messages.batches` methods, the batch's `processing_status` field read `in_progress` right after creation and changed to `ended` when processing finished. Your check should therefore compare against that value:

```python
batch = client.beta.messages.batches.retrieve(batch_id)
if batch.processing_status == "ended":
    print("Batch processing complete!")
```

Here `client` is an `anthropic.Anthropic()` instance and `batch_id` is the `id` returned when the batch was created. To see how the individual requests turned out, read the batch's `request_counts`.